Collect first, download second: that is the order a Claude Enterprise export follows in the Compliance API, because uploaded chat files, tool-generated files, and chat artifacts can't be listed by themselves. Step one walks the messages of each chat and gathers entries from `files`, `generated_files`, and `artifacts`, adding IDs from the project attachments endpoint for project uploads. Step two fetches each item by ID (by `version_id` for an artifact). Only the artifacts that come from List code artifacts skip the collection step.